The MCP Tasks and Events Working Group has a success criterion about the problems that block stabilization of Tasks, the Model Context Protocol extension for durable asynchronous execution. Two kinds of blocker are named: lifecycle ambiguities and conformance gaps. The criterion allows two outcomes for them. They can be resolved, or they can be explicitly dispositioned, meaning that the group states a decision on them.